**Q: In the Zoom Probe SDK Diagnostic Page Pattern, the speaker settings go first in the audio test call, don't they? I keep second-guessing the argument order.**

It's the other way around: the microphone settings come first. In the Diagnostic Page Pattern example, part of the Zoom plugin's probe-sdk skill in Anthropic's knowledge-work-plugins repository, audio is tested with `prober.diagnoseAudio`, where `prober` is a `Prober` instance from `@zoom/probesdk`:

```javascript
const audioResult = await prober.diagnoseAudio(
  { audio: { deviceId: micId }, video: false },
  { audio: { deviceId: speakerId }, video: false },
  5000
);
```

The first argument carries the microphone's ID (`micId`), the second carries the speaker's ID (`speakerId`), and the third is the number 5000. The two settings objects have the same shape and both set `video: false`, so only the device ID and the position tell them apart.